Before handing over her approved plan for a new class schedule, a yoga studio owner wants to know in what order the work will happen and where she gets a say. The canva-creator skill in Anthropic's small-business plugin answers with a fixed sequence. It starts from the approved content brief and runs five sequential stages:

```
brief → calendar → asset inventory → Canva designs → copy → HubSpot staging
```

The brief is the input. The five stages are the posting calendar, the asset inventory, the Canva designs, the copy, and the staging of social posts in HubSpot. Each stage is gated by owner approval. For the studio owner, this means the calendar is settled before assets are inventoried, and nothing reaches HubSpot staging until she has approved the earlier stages.